The Zoom plugin is a partner-built Claude plugin in Anthropic's knowledge-work-plugins GitHub repository, and its video-sdk skill contains a lifecycle workflow page for React Native. That page recommends six steps for React Native Zoom Video SDK integrations:

1. Initialize the provider/SDK config.
2. Register SDK event listeners.
3. Join the session using a backend-signed JWT token.
4. Drive media and features via helpers.
5. React to event callbacks for UI and session state.
6. Leave the session and clean up SDK resources.